Data classes and checked exceptions are two patterns that the Anthropic Java SDK leaves out on purpose. Adding a field to a data class is not backwards compatible, and the SDK does not want a breaking change each time a class gains a field. Checked exceptions are verbose to handle and encourage handling errors at a level of abstraction where nothing can be done about them. Because of the function coloring problem, they are also tedious to propagate and work poorly with lambdas.